A florist's delivery-routing service runs on Node.js, and its developer has found a cURL example for starting an agent. She searches npm for a separate agents package and meanwhile starts turning the cURL request into method names by guesswork.

Claude Managed Agents is reached from TypeScript through the `@anthropic-ai/sdk` package:

```bash
npm install @anthropic-ai/sdk
```

```typescript
import Anthropic from "@anthropic-ai/sdk";

const client = new Anthropic();
```

The default import is `Anthropic`. Three namespaces under `client.beta` cover the common flows: `client.beta.environments`, `client.beta.agents` and `client.beta.sessions`, each with a `create` method. An agent has to be created before a session can refer to it.

The guesswork should stop. Whenever she needs an unfamiliar class, method, namespace or field, the TypeScript SDK repository or the relevant docs page gives the real name. TypeScript bindings should not be extrapolated from cURL shapes or from another language's SDK.